A product manager for a travel-itinerary generator on the Claude API asks for one number. The developer has three speed changes, each measured alone, and offers the sum of their savings as the gain from shipping all three on a newly chosen model.

A measured latency search, which weighs changes on the project's eval, doesn't accept that sum. A stack of changes counts only once that exact configuration has been measured. Changes interact, so individual shares needn't add up to the whole gain, and a change measured on one model is only an estimate on another.

The developer should switch all three on together, on the exact model, effort and thinking settings intended, and run that setup over the eval tasks interleaved with the baseline (the current setup). If the stack is chosen as a result, a fresh final pass supplies the numbers reported.